**Turning a prompt into a slash command in Claude Code**

Building a new slash command in Claude Code calls for a skill, because a skill can package scripts, templates or reference docs together with the prompt. There is also a single-file form, where one saved prompt becomes a command that you type or that Claude matches to a task. Such files sit in `.claude/commands/`; for example, `deploy.md` there gives you `/deploy`.